**Spend, funding, user and policy tools in the Navan plugin for Claude**

The Navan plugin in the Claude marketplace lists three admin tools for spend and funding:

```
expense___admin_summarizeSpend
expense___admin_listSpendAnalysisOptions
expense___admin_listCreditLineFundInformation
```

It lists three more admin tools for users and policy:

```
expense___admin_readUser
expense___admin_readUsers
expense___admin_readUserPolicy
```

The names in the first group refer to a spend summary, spend analysis options and credit line fund information. Those in the second refer to one user, several users and a user's policy. All six carry the `expense___admin_` prefix.